Search results from one request become available to Claude again in a later request because the Claude Messages API decrypts a value that the application sends back. For the web search tool, that value is `encrypted_content`, present on every `web_search_result`; losing or editing it triggers a 400 validation error. The rest of the result is readable. The source page's address is in `url`, its title is in `title`, and the time of the site's last update is in `page_age`, written like this:

```json
{"page_age": "April 30, 2025"}
```